**roadmap-update: Create new roadmap**

"Create new roadmap" is the operation in the roadmap-update skill, from Anthropic's Product Management plugin, for building a roadmap from scratch. The skill tells Claude to ask about the timeframe (quarter, half or year) and about the preferred format: Now/Next/Later, quarterly columns, or OKR-aligned, where OKR stands for Objectives and Key Results. Claude is also to gather the list of initiatives to include.